**`text` versus `cited_text` in a cited block**

`text` and `cited_text` hold different words in a Claude API response with citations enabled. The block's `text` is how Claude phrases the claim in its answer. `cited_text`, found inside each citation attached to that block, is the exact passage from the document.

```json
{
  "type": "text",
  "text": "water is essential",
  "citations": [
    {
      "type": "page_location",
      "cited_text": "Water is essential for life.",
      "document_index": 1,
      "document_title": "PDF Document",
      "start_page_number": 5,
      "end_page_number": 6
    }
  ]
}
```

Here the claim is shorter than the sentence it rests on.